Updating a record, creating new content or executing a task in another application can be done from inside a Claude conversation, and so can searching files, pulling up documents and analyzing data. These abilities come from connectors, the links that attach Claude to a user's applications. Not every connection offers the full list. The permissions a user has granted set one limit, and the connector itself sets another: if it does not allow actions, Claude cannot perform them in that application.